**Type mismatch when reusing tools for `CountTokens`**

*With the Claude C# SDK, I built my tools for `client.Messages.Create` and figured the same typed collection would drop into `client.Messages.CountTokens`. Both params classes have `Tools`, so aren't they the same type?*

They share a property name but not a type. On `MessageCreateParams`, `Tools` uses the union type `ToolUnion`. On `MessageCountTokensParams`, the class for token counting, `Tools` uses a separate union called `MessageCountTokensTool`. A union here is a type that holds one of several kinds of tool definition.

You don't need to hunt for the difference ahead of time. Where the two unions clash in your code, the C# compiler reports it, and that's your cue to supply `MessageCountTokensTool` for the counting request.